Forty thousand song lyrics went to Claude for mood labels in one bulk job, and the status now says it has ended. The developer of this karaoke app needs a Go loop that walks through the output one item at a time and notices if reading breaks off halfway.

For the Message Batches API, Claude Platform's asynchronous route for Messages API requests, the Go SDK provides `ResultsStreaming`, which returns a stream of results:

```go
stream := client.Messages.Batches.ResultsStreaming(ctx, batch.ID, anthropic.MessageBatchResultsParams{})
defer stream.Close()
for stream.Next() {
    result := stream.Current()
    fmt.Println(result.CustomID)
}
if err := stream.Err(); err != nil {
    log.Fatal(err)
}
```

`defer stream.Close()` follows right after the stream is opened. `stream.Next()` advances the loop and `stream.Current()` yields the result. The `stream.Err()` check after the loop surfaces any error. Results come in any order, so `CustomID`, the ID assigned to each request, links a result to its song.